# Design note: tracking background work in a TypeScript Agent SDK app

**Goal.** Show a list of background tasks, how each one got there, and whether it ends together with the subagent that owns it. The data comes from `BashOutput` (the `Bash` tool's result) and `MonitorOutput` (the `Monitor` tool's result).

**Identifying tasks.** A `BashOutput` for a background command carries `backgroundTaskId`. A `MonitorOutput` carries `taskId`, the background task ID of the running monitor, along with `timeoutMs`. To cancel a monitor's watch early, pass its `taskId` to the `TaskStop` tool.

**Recording the origin.** A command can start in the background explicitly or move there after hitting its timeout. In the second case, `timedOutAfterMs` is set to the timeout in milliseconds. This field requires Claude Code v2.1.210 or later.

**Recording the lifetime.** Ownership decides how long a backgrounded command lasts. If a subagent running in the foreground owns it, the command ends when that subagent's run ends, and Claude Code sets `backgroundEndsWithFinalResponse` to `true`. Commands started by the main conversation or by background subagents survive the turn, and for those the field is omitted. It requires Claude Code v2.1.227 or later. Monitors have a similarly named optional field, `endsWithFinalResponse`, which is `true` when the monitor stops at the calling subagent's final response.

Both lifetime fields are typed as an optional `true`, so each is either `true` or absent:

```typescript
import type { BashOutput, MonitorOutput } from "@anthropic-ai/claude-agent-sdk/sdk-tools";

const fromBash = (out: BashOutput) => ({
  id: out.backgroundTaskId,
  timedOut: out.timedOutAfterMs !== undefined,
  endsWithSubagent: out.backgroundEndsWithFinalResponse === true,
});

const fromMonitor = (out: MonitorOutput) => ({
  id: out.taskId,
  timeoutMs: out.timeoutMs,
  endsWithSubagent: out.endsWithFinalResponse === true,
});
```